**Q: Do I have to clean up a workflow run's threads afterward? Also, why do some show `terminated` while the run is still going?**

No cleanup is needed from you. In Claude Managed Agents (beta), the server archives every thread of a workflow run (the execution of a multi-agent program your agent wrote) no later than the run's end. It may archive a thread sooner, once the thread returns its result or the run finishes with it, which explains a `terminated` status mid-run.

If a thread is still running or waiting on your client when it's due to be archived, the server stops it first. Archiving doesn't remove the thread from the thread list: it stays there with status `terminated`.